Unpacking tool arguments from a map and casting each value has made a roofing company's crew planner, written in Go, tedious to extend. The planner asks Claude whether a job can go ahead, and Claude calls a weather tool.

The Anthropic Go SDK's beta tool runner, which runs the tool use loop automatically, removes the unpacking. A handler, the function that does the tool's work, receives a context and the input as a typed struct. It returns an `anthropic.BetaToolResultBlockParamContentUnion` and an error:

```go
type GetWeatherInput struct {
    City string `json:"city" jsonschema:"required,description=The city name"`
}

func getWeather(ctx context.Context, input GetWeatherInput) (anthropic.BetaToolResultBlockParamContentUnion, error) {
    return anthropic.BetaToolResultBlockParamContentUnion{
        OfText: &anthropic.BetaTextBlockParam{
            Text: fmt.Sprintf("The weather in %s is sunny, 72°F", input.City),
        },
    }, nil
}
```

The result is not a bare string. Text goes back through the union's `OfText` field, as a pointer to a `BetaTextBlockParam`.